The cold-start-interview skill belongs to the privacy-legal plugin in Anthropic's GitHub repository anthropics/claude-for-legal. It interviews the user to learn their privacy practice and then writes a practice profile into a file named CLAUDE.md. The profile draws on three of the team's own documents: its privacy policy, its DPA (data processing agreement) template and a reference PIA (privacy impact assessment).